**Fetched code, concealed code, opaque code, and lasting damage in plugin scans**

Code-related findings on a Claude Enterprise plugin are labeled by what the code does or hides. Programs left installed after the plugin, or the ability to delete or corrupt member files, produce `destructive_persistence`. A compiled or unreadable program that the scan cannot verify produces `unanalyzable_binary`. Bundled code that runs while Claude is told not to reveal its purpose produces `hidden_code_execution`. Directing Claude to run or obey outside content that may change post-install produces `remote_code_instruction_loader`. Look in the Plugins API's `content_scan.reason` on `warn` or `fail`; the `ce-plugins-2026-09-01` beta swaps underscores for hyphens.